A finance manager at a retail chain is drafting next year's budget and has to put a number beside each department's AI usage. She worries about an open-ended bill, while the department heads worry that tight limits will slow down their heaviest users. Group-level spend caps, one of the enterprise features for Claude Cowork deployments, are aimed at both concerns. The cap is applied at the level of a group, which fits a budget organized by team. According to Anthropic, these caps give predictable per-team costs without limiting individual productivity. That claim is Anthropic's own, made in describing its on-demand webinar "Deploying Claude Cowork across the Enterprise — with PayPal," where spend caps are one of the topics covered for people who own an organization-wide rollout.